**Store the new token: the restart point after a failed switch**

**Store the new token** is the first step of a Docker Compose connect token switch for a Claude Enterprise MCP tunnel. It writes the new token to `data/connect-token` in the deployment directory. It is also where a retry begins. After a second tunnel client has failed, been removed, and had its cause corrected, start again at this step, then start a second tunnel client and stop the old one as before.